Writers at an indie game studio want an assistant that reads the entire lore bible, looks at concept art, and drafts quest dialogue. The tools programmer has been cutting the lore into small pieces. An artist also asks whether the assistant could draw new characters.

Claude Sonnet 5.6 covers the reading and the writing. Its context window, the amount of material it can work with at once, is 1M tokens, so a lore bible below that size needs no cutting. Input can be text and images, which lets concept art go in beside the lore.

Two limits shape the design. Claude Sonnet 5.6 produces text only, so it can describe a character in words but not return a drawing. Its max output is 128K tokens, the limit on the synchronous Messages API, so longer scripts need more than one response.